`confirm_routing` changes how `/commercial-legal:review`, in Anthropic's Commercial Counsel plugin, behaves after choosing review skills. With `true`, Claude is told to show the message below, wait for confirmation and apply any correction from the user. With `false`, it proceeds silently and logs the routing decision at the top of the review memo so the user can see what was applied.

```
I'm going to review this as: [agreement type(s)].

Documents identified:
- [Main agreement title] → [skill]
- [Exhibit A title] → [how it will be handled]
- [Exhibit B title] → [how it will be handled]

Sound right? (yes / no — or tell me what I got wrong)
```